**Who answers for what travels through a tunnel?**

Your organization does. All traffic and content moving between Claude and your private Model Context Protocol (MCP) servers is your responsibility, and so is complying with the third-party acceptable-use policies that apply, such as Cloudflare's. Following the deployment guidance and restricting network access for your proxy and servers also sit with you. Anthropic handles tunnel access control and keeps Claude's requests to tunnels owned by your organization. MCP tunnels on Claude Platform, a research preview, call this split the shared responsibility model.